**We're about to start integrating Checkout.com and honestly can't tell which approach suits our app. Can the Checkout.com plugin in the Claude marketplace help us decide?**

It has a tool for that decision. The plugin supplies the Checkout.com MCP, a set of documentation and payment tools, and one of them is the Guide tool, whose identifier is:

```
developer-documentation___guide
```

Under the heading "GET ONBOARDING GUIDANCE," the marketplace listing says to ask your AI agent to use the Guide tool to help you choose the best integration path. The two things that the choice is fitted to are your use case and your tech stack.